The regulatory-legal plugin in Anthropic's claude-for-legal repository stores its practice profile and configuration in one file:

```
~/.claude/plugins/config/claude-for-legal/regulatory-legal/CLAUDE.md
```

The file survives plugin updates, so setup runs only once. The profile improves with use, because skills say when an output used a default that should be tuned. The user can re-run setup, edit the file directly or tell a skill to record a new position.